**Why an archived credential is missing from a vault listing**

When a vault's credentials are listed on the Claude API with no query parameters, any credential that has been archived is absent from the response. That is the default behavior of the beta List Credentials endpoint. To see archived credentials alongside the others, the caller switches on the optional boolean query parameter that governs them, `include_archived`, by changing it from its default of `false` to `true`.

```
GET /v1/vaults/{vault_id}/credentials?include_archived=true
```